Priya built a data-lookup subagent whose definition file declares its own server connection at the top. It works in her trusted checkout. In a scheduled `claude -p` run on a fresh clone, the subagent has no access to that server.

What she wrote is an inline `mcpServers` entry in the subagent's frontmatter, and Claude Code ties it to workspace trust. Before a folder is trusted, Claude Code doesn't use inline `mcpServers` in the frontmatter of a subagent that comes from the repository or from an `--add-dir` directory. That applies to `claude -p` and SDK sessions in a never-trusted folder. It also applies to interactive sessions where only a parent folder was trusted, and there no trust dialog is offered for them.

To fix the scheduled run, Priya sets `projects["<path>"].hasTrustDialogAccepted` to `true` in `~/.claude.json` for the clone's root. The debug log line for the skipped server prints the exact key.